**Telling which IAM role sent a session message**

An application following a Claude Managed Agents session on Amazon Bedrock through the beta Stream Events endpoint can see who posted a message. In Anthropic's sample `user.message` event, the sender is an AWS IAM role named `ExampleRole`, described by three values: an ARN under `arn`, an identifier under `role_id`, and the label `role_actor` under `type`.

```json
{
  "arn": "arn:aws:iam::111122223333:role/ExampleRole",
  "role_id": "AROAEXAMPLEID",
  "type": "role_actor"
}
```

The event stores this object under the key `sent_by`, alongside `id`, `content`, `type` and `processed_at`.